The fallback credit token is absent from refusals in a Claude Message Batch, which is a group of Messages API requests run asynchronously. A batch result with the stop reason `refusal` gives the developer no such token to pass along. The consequence falls on prompt caching: when the refused request is retried on another model, whatever prompt cache it uses has to be written again, and the retry pays for that write.